One `.txt` file per PDF, or one combined file named `batch_merged.pdf`: these are the two outputs of the pypdf batch example in Anthropic's pdf skill (REFERENCE.md in anthropics/skills). The text route joins each page's `page.extract_text()` and writes it in UTF-8 to a path where `.pdf` becomes `.txt`. The combining route feeds all pages from every `PdfReader` into one `PdfWriter` using `writer.add_page(page)`. They correspond to `operation='extract_text'` and `operation='merge'` in `batch_process_pdfs`; the text route's core is shown here.

```python
reader = PdfReader(pdf_file)
text = ""
for page in reader.pages:
    text += page.extract_text()

output_file = pdf_file.replace('.pdf', '.txt')
with open(output_file, 'w', encoding='utf-8') as f:
    f.write(text)
```